A customer support agent normally looks up orders through an MCP server on the company's internal network. Today it keeps chatting but has none of its order lookup tools.

A self-hosted Claude Managed Agents session doesn't stop when it can't reach an MCP server. It continues without that server's tools, so the fix is to reconnect. First correct the connection or authentication failure. Because this MCP server sits inside the company network, the developer should check that the Managed Agents server is allowed to reach a private address.

Next, send the session a message, since the server retries most failed connections on each turn. Some failures are never retried, and if the tools are still absent after that message, a new session is needed.